Dmitri runs a three-person startup that builds a recipe assistant on the Claude API. He had heard that some companies arrange for Anthropic not to keep their requests and responses, and he assumed any API customer could have it just by wanting it.

What he was describing is a zero data retention (ZDR) arrangement, and it is not open to everyone automatically. Anthropic offers it to some Claude Platform (Claude API) customers and some Claude Code for Enterprise customers, and each arrangement is subject to Anthropic's approval. Being a paying API customer does not by itself mean the arrangement exists. Dmitri's next step is to contact Anthropic's Sales Team, which handles zero data retention questions from current and prospective Claude Platform customers, and to wait for Anthropic to review his organization's request before counting on it.